**Comparison: what Claude collects, what it assesses, and what the brief records**

The customer-escalation skill in Anthropic's customer-support plugin deals with customer and impact information at three stages: context gathering, impact assessment, and the written escalation brief. Each stage handles it differently.

**Collected.** The skill tells Claude to pull context from these tools:

| Tool | What it supplies | Condition |
|---|---|---|
| Support platform | Related tickets, communication timeline, previous troubleshooting | None stated |
| Chat | Internal discussions, similar reports from other customers | None stated |
| Knowledge base | Known issues, workarounds, documentation | None stated |
| CRM (customer relationship management system) | Account details, key contacts, previous escalations | If connected |
| Project tracker | Related bug reports or feature requests, engineering status | If connected |

**Assessed.** Business impact is quantified on five dimensions. Breadth counts the customers or users affected and asks whether the count is growing. Depth separates being blocked from being inconvenienced. Duration is how long the issue has run. Revenue covers ARR (annual recurring revenue) at risk and pending deals affected. Time pressure asks whether a hard deadline exists.

**Recorded.** The brief's Impact section has four fields rather than five: customers affected, workflow impact, revenue at risk (if applicable), and time in queue. A separate Customer Communication section covers the customer's side of the matter. It notes the last update sent to the customer, what the customer is expecting and by when, and the escalation risk, which is the chance that the customer escalates further if the issue is not resolved.